An instructor who runs workshops for first-time founders likes an Anthropic tool that interviews a founder, scopes a first version of an agent and launches it. He wants to change its questions to suit his students, and wonders whether he may make his own version or must get the changes accepted by Anthropic.

The tool is the Claude Code skill in the GitHub repository anthropics/launch-your-agent, used for building on Claude Managed Agents. Its CONTRIBUTING.md file answers him directly: "Feel free to fork it and adapt it under the terms of the Apache 2.0 license." A fork is his own copy of the repository, where he can edit the skills kept in `.claude/skills/`, provided he follows that license.

Sending the edits back is not an option. The same file states that the repository is not maintained and accepts no external issues or pull requests, so his adaptations stay in his fork.